An auction house's cataloguing agent drives an old desktop inventory program with mouse and keyboard, and all of its model calls go through Amazon Bedrock. Its developer has heard that upgrading to Claude Fable 5.2 forces a rewrite of the screen-control code.

On Amazon Bedrock it doesn't. Claude Fable 5.2 accepts the earlier computer use tool, `computer_20251124`, on that platform, and Claude Mythos 5.2 accepts it there too. With the InvokeModel API, include this value in the `anthropic_beta` array of the request body:

```json
"anthropic_beta": ["computer-use-2025-11-24"]
```

Amazon Bedrock is the single exception. On every other platform, such as the Claude API, a `tools` entry of type `computer_20251124` sent to Claude Fable 5.2 returns a 400 error, and the `computer_toolset_20260801` toolset must be declared instead. That rewrite would come due if the agent ever left Amazon Bedrock.